`/discover` and `/plugin-install` are slash commands in the Salesforce Development plugin for Claude Code. `/discover` can do three things: show ranked what's-next nudges across the six-stage journey, run org feature detection on demand, or find an uninstalled plugin that matches a specific task. `/plugin-install` confirms and installs exactly one uninstalled entry from the plugin catalog, or it records an explicit decline.